**Two of our apps request a scope that isn't enabled. One logs `invalid_scope`, while the other's users land on an error page. Why the difference?**

They probably start Claude sign-in differently. With signing in with Claude, a Beta Service, a standard authorization request that asks for a scope not allowed for the app produces an error page and no redirect. The pushed authorization request (PAR) endpoint, or the token endpoint, reports the same problem as `invalid_scope`.

The remedy is identical: turn the scope on from the app's **Permissions** tab, or stop requesting it. For the app showing the error page, also inspect the other parameters, because a missing or invalid parameter in a standard authorization request produces an error page without a redirect as well.